**Real word-by-word output instead of a fake typing effect**

To make long product descriptions feel lively, Marco's online shop waits for the agent's complete reply and then reveals it letter by letter with a timer. Editors still sit through the full wait first. The agent runs on Claude Managed Agents (beta) on Amazon Bedrock.

Marco can preview the real text as it is written. On the Stream Session Thread Events endpoint, passing `agent.message` in the `event_deltas[]` query parameter makes the connection receive `content_delta` fragments of the agent's message while it is being produced:

```http
GET /anthropic/v1/sessions/{session_id}/threads/{thread_id}/stream?event_deltas[]=agent.message
```

He displays the fragments as a draft. Because deltas are best-effort, he saves only the final `agent.message` event, which carries the complete content. When an error or interrupt ends the model request early, there is no final event, and `span.model_request_end` closes the preview.